`TryGetHeaderValues`, `RequestID` and `Deserialize()` are all used on the object that a `WithRawResponse` call returns in the Anthropic C# SDK. The first reads an HTTP header by name, the second holds the request id, and the third is awaited to get the usual `Message`. A single Claude API call therefore yields the HTTP details and the parsed body, including `message.ID`.

```csharp
using var response = await client.WithRawResponse.Messages.Create(new MessageCreateParams
{
    Model = "claude-opus-5-6",
    MaxTokens = 1024,
    Messages = [new UserMessageParam { Content = "Hello" }],
});

if (response.TryGetHeaderValues("anthropic-ratelimit-requests-remaining", out var values))
{
    Console.WriteLine(string.Join(", ", values));
}
Console.WriteLine(response.RequestID);

Message message = await response.Deserialize();
Console.WriteLine(message.ID);
```